"Claude's unedited thoughts, live" reads the draft label on a side panel in a screenwriting feedback tool. The panel streams text while Claude works through a script's plot problems, and the developer wants to know whether the label is accurate.

It isn't. When an application streams Claude's thinking, as in Anthropic's Claude Platform example "Streaming thinking summaries", what appears is a summary and not the raw thinking. A different model writes that summary from Claude's full thinking and keeps the key ideas. A label such as "Summary of Claude's reasoning" describes the panel correctly.

No setting changes this, since no `display` value on the Claude API returns the raw thinking. In the rare case that a developer needs it, the route is to contact Anthropic sales at sales@anthropic.com. Billing covers the full thinking, not only the summary that writers read.